Reconnecting a Claude Tag authorization server starts with the same **Token endpoint** as before. In **Issuer URL**, enter the audience copied from the server's old row, or leave the field empty if the row showed none. Choosing the server's earlier bundle, when the **Access bundle** list offers it, keeps the `profile_id` in its tokens the same. Once you click **Connect server**, Claude can use the connection in that bundle's places with no **Methods** or **Path prefixes** limits. Set them again right away in **Edit connection**, and make sure any **Path prefixes** cover each path you added to **Allowed API paths**.